`assertion` and `exchange`, two groups under `inference.credentials`, carry independent authentication and trust settings on a self-hosted Claude Managed Agents server using `oauth_exchange`. For the assertion callback, `assertion.auth.type` is required and takes `mtls` or `bearer_file`, and `assertion.auth.ca_file` names the trusted certificate authorities. For the OAuth token endpoint, the equivalents are `exchange.auth.type` and `exchange.ca_file`. Both `ca_file` values are paths to PEM files. Once you set `exchange.auth`, `inference.credentials.exchange.client_id` becomes required too.